A persona, a tone rule or a formatting standard settled before the first user turn should sit where prompt caching can reuse it on every later request. In the Claude Messages API that place is the top-level `system` field, part of the stable prefix ahead of all messages. The same field is the answer for an application whose model can't take system instructions appended mid-conversation and which can't migrate to a supported model, though changing it then invalidates the cache for whatever comes after it.